A platform engineer is drawing a diagram of how Claude will fetch runbooks from Notion for the on-call channel. She has one box she cannot place: at what point does the Notion secret get attached, and does she need to arrange for it to be put inside the sandbox?

With Claude Tag's Notion connector she has nothing to arrange there. A component called the Agent Proxy injects the credential at the network boundary, outside the sandbox. Her part is to create an internal integration in Notion, share the runbook pages with it, and enter its secret in the "Claude's integration secret" field at **Organization settings > Claude Tag > Claude's connectors**. On her diagram, the secret belongs with the Agent Proxy at the network boundary, on the path to `api.notion.com`, the preset allowed website.